**Legacy job on a pre-4.6 model: switch it to adaptive too?**

*We're standardizing our TypeScript codebase on adaptive thinking. One nightly job still runs on a Claude model older than Opus 4.6. Find-and-replace there as well?*

Leave that job out of the replacement. Adaptive thinking is the Claude API setting for Fable, Mythos 5/5.1/5.2, Opus 4.6+ and Sonnet 4.6+. Models that predate that group are configured with thinking enabled and a token budget instead, where `N` is the number you choose:

```typescript
thinking: { type: "enabled", budget_tokens: N },
```

Revisit the line when the job's model changes. A move into the adaptive group calls for `thinking: {type: "adaptive"}`, and on Claude Opus 5.6, Claude Sonnet 5.6 or Claude Opus 5.5 a leftover `budget_tokens` causes a 400.